**Q: I changed `deletion_protection` to `false` in my config, ran `terraform destroy` on my Claude Gateway trial, and it still refused. What did I miss?**

You skipped an apply. In the Cloud Run Terraform example in the anthropics/claude-code repository (`examples/gateway/gcp/terraform/`), the `deletion_protection` variable defaults to `true` on Cloud SQL and Cloud Run to block accidental deletion. The provider checks the value recorded in Terraform state, not the one in your config, so an edit alone changes nothing for destroy. After setting `deletion_protection = false`, record it in state first:

```bash
terraform apply
terraform destroy
```

Expect the destroy to stop later at the VPC network, because the Private Services Access peering is intentionally left in place and must be deleted manually.